**Q: Our profile has `requireCoworkFullVmSandbox` set to `true`. It never did anything in Claude Desktop on our cloud provider, so I figured it's harmless to leave for the Claude Enterprise move.**

It isn't harmless. Claude (third-party), the app on your cloud provider, ignores that key, but Claude Enterprise applies it when it's in the policy or profile that carries your Claude settings. Tasks then run only in the VM sandbox, and the migration waits until the key is gone.

Remove it as part of the configuration change and leave it removed. Setting it again later stops users from continuing their migrated tasks. An organization that needs tasks in Claude Enterprise to run only in the VM sandbox should ask its Anthropic account team before migrating.